A technical writer is drafting an internal guide for colleagues who add Zoom video to Unity games. She has been copying feature names from Android documentation, and a reviewer reports that one term cannot be found in the Unity pages.

A mismatch like this is anticipated by the Zoom plugin for Claude, a partner-built plugin in the anthropics/knowledge-work-plugins repository. The Unity versioning and compatibility reference in its video-sdk skill warns that "Some docs and feature names may differ between wrapper and native platform references." The wrapper is the Zoom Video SDK package for Unity; the native platform references cover SDKs such as Android, iOS and macOS.

A missing term may be a naming difference, though the reference also treats the wrapper as a potentially partial feature surface versus native SDKs. She should check each name in the wrapper's own reference docs before putting it in her guide.